**Factual accuracy checks in the earnings-analysis skill**

In Anthropic's anthropics/financial-services repository, the best-practices reference of the earnings-analysis skill lists factual-accuracy checks for an earnings update report. Neither the ticker symbol nor the company name may contain a typo. Dates must be current and accurate, and references to quarters and years must be correct. The list also covers year notation, in which "A" marks an actual figure and "E" marks an estimate, and the report must apply those letters correctly.